**Q: We manage our Anthropic organization with Terraform. Is there a resource for switching the Compliance API on, or is that outside what the provider covers?**

The provider covers it. The Anthropic Terraform provider, whose code lives in the GitHub repository anthropics/terraform-provider-anthropic, includes a resource named `anthropic_compliance_settings`. That resource controls whether the Compliance API is turned on for the organization, so the on-or-off setting can sit in the same configuration as the rest of your organization's resources. Its scope is the organization itself. The provider, which manages an Anthropic organization and Claude Managed Agents resources as code, is public beta pre-release software, and breaking changes may require updates to your configuration as development continues.